Mei's tool returns a plain list of weather warnings, so she wants to declare its result as a bare array. Some of the dispatchers at her delivery company still run older client software, though, and she wants her Model Context Protocol (MCP) server to work for them too.

The safe shape is an object that contains the list. A tool's output schema tells clients what data to expect, and MCP clients that use protocol version 2025-11-25 or earlier only accept an object at its top level. The `get_alerts` tool in the official weather server example for the TypeScript MCP SDK wraps its list for exactly this reason:

```typescript
import * as z from "zod/v4";

const alertsOutputSchema = z.object({
  alerts: z.array(z.object({ event: z.string(), area: z.string() })),
});
```

The item fields are shortened here. Mei keeps her `z.array(...)` but places it under a key such as `alerts`, and her handler returns `structuredContent: { alerts }`.